Hidden instructions are directions carried inside content that Claude is given, and files, transcripts and web pages can all contain them. A non-promptable offering, one with limits that its product enforces, guards against them in two ways. The builder follows Anthropic's guidance on indirect prompt injection, and connects Claude to only the tools and data that the task needs.